A project-level CLAUDE.md file gives Claude Code context about one repository. Anthropic's guide "Scaling agentic coding across your organization" recommends naming the file `CLAUDE.md`, placing it in the repository root, checking it into git and committing it to the main branch. Handled this way, the file is shared across sessions and with the team, and every developer who clones the repository automatically inherits the project's Claude Code configuration and context.